**The "negligible adoption" criterion in SEP-2596**

"Negligible adoption" is a criterion in SEP-2596, the Model Context Protocol's feature lifecycle and deprecation policy created on 2026-04-17. It permits the project to deprecate a specification feature on adoption grounds. When the policy was written, the MCP project had no shared telemetry for measuring usage. Until a telemetry source exists, the criterion relies on attestation from SDK maintainers. Which source should eventually supply that data was listed among the SEP's open questions.